A logistics company runs two tools on the Claude Messages API. One sorts routine shipment emails and has become slow and expensive. The other analyzes delivery delays and gives thin answers.

Both problems point to effort, the setting that changes how readily Claude thinks before answering and how deep that thinking goes. The email sorter should run at lower effort, since lowering it is the remedy when routine requests take too long or cost too much. The delay analyzer should run at higher effort, since raising it is the remedy for shallow answers.

Sometimes only one turn is unusual, such as a single hard question in the middle of the email work, or a trivial one during an analysis. For that one turn, the developer can steer thinking from the prompt.